**Q: New lecturer here. Is there any data on what other faculty do with Claude?**

Read "Anthropic Education Report: How educators use Claude". It presents research on 74,000 educator conversations and shows faculty using Claude in three areas: teaching, research, and building learning tools.

You can find it on Claude Academy in the "Collaborating with AI" collection, which teaches the AI Fluency framework for collaborating with AI safely and effectively. The educator study is one of four Anthropic Education Reports there. For the view from your students' side, the collection also includes "Anthropic Education Report: How university students use Claude", which describes how students bring Claude into academic work and relies on real conversations rather than surveys.